Rafael supports a law office that operates as a Zoom sub account. A partner has a new assistant, and the firm wants updated headshots and a branded backdrop for calls. He checks whether one permission reaches all of these details.

Zoom's classic `user:master` scope, an OAuth permission for viewing and managing a sub account's user information, lists calls for each. In `classic-scopes.md`, from the Zoom plugin in Anthropic's knowledge-work-plugins repository, it covers "Add assistants", "List user assistants", "Delete a user assistant" and "Delete user assistants". For images, it covers uploading and deleting a user's profile picture and uploading and deleting Virtual Background files. It also includes "List user schedulers", "Delete a scheduler" and "Delete user schedulers", along with "Get user permissions" and "Get user summary".